**Q: If an idle event lists a tool call, that means nobody has picked it up yet, correct? Asking about Claude Managed Agents sessions with async tools.**

Not necessarily. In a session created with `async_tools={"type": "enabled"}`, the same call can be listed in several `session.status_idle` events, and the list can include a call that your client has already started. A slow tool that is still working in the background might be named again, and code that launches everything in the list would run it a second time.

Your client has to make sure that each call runs once. Record the call's event ID before you start it, and check that record before you launch anything. Keep the record in storage that outlives the client, and save each result there before you send it.